A deal team lead has six people and one acquisition to examine, and she wants to split the investigation into areas she can hand out. The `dd-checklist` skill in the private-equity vertical plugin of Anthropic's anthropics/financial-services repository divides due diligence into seven such areas, which it calls workstreams: Financial, Commercial, Legal, Operational, HR / People, IT / Technology, and Environmental / ESG (environmental, social and governance).

Two of the seven carry conditions. IT / Technology diligence is marked for tech-enabled businesses, and Environmental / ESG diligence applies where applicable. The other five are listed without a condition. The skill tells Claude to generate a checklist across all major workstreams, tailored to the target's sector, and its status table has both a Workstream column and an Owner column, so the lead can record who holds each item.